**No, and tell the agent why** is one of three answers to the **Allow tool call?** prompt in the terminal view of `ant beta:sessions connect` (`ant` CLI 1.32.0 or later); the others are **Yes** and **No**. It denies the pending tool call in the Claude Managed Agents session and lets you type an explanation. The CLI reports any of the three choices as a `user.tool_confirmation` event, and the explanation you enter travels in that event's `deny_message`.